**`compaction_control` on the Python tool runner**

`compaction_control` is the parameter that enables SDK-based automatic context compaction, which replaces a long conversation history with a summary. It is added to `client.beta.messages.tool_runner` in the Anthropic Python SDK (0.74.1 or later), and the rest of the workflow stays unchanged.

```python
runner = client.beta.messages.tool_runner(
    model=MODEL,
    max_tokens=4096,
    tools=tools,
    messages=messages,
    compaction_control={"enabled": True},
)
```

The Claude Cookbook tutorial of November 24, 2025 recommends server-side compaction instead for Opus 4.6. It presents the SDK-based approach as useful for older models or for summarizing with a different, cheaper model.